A development director at a small food bank has a board meeting coming up and needs to learn which foundations give to organizations like hers. She already works in Claude and would like to do the research there.

Candid is a plugin that fits this job. It is listed in the Claude marketplace at claude.com/marketplace/plugins/candid, where its one-line description reads "Research nonprofits and funders using Candid's data". That description covers both sides of her question, since it names nonprofits as well as the funders that she hopes to approach, and it makes clear that the research draws on Candid's own data.

To get started, she opens that marketplace address and selects the "Add to Claude" link on the Candid page, which opens in a new tab.